"Where do I even get the credential?" reads the first comment on a pull request for a property-management company's admin portal, which will show the firm's Claude Enterprise organizations and their settings.

The portal needs a Compliance Access Key (`sk-ant-api01-...`), the only key type that the Compliance API's directory and settings endpoints accept. It is created in claude.ai, or at admin.claude.com when the parent organization is enrolled in Centralized Management. An Admin API key (`sk-ant-admin01-...`) is no substitute and returns 403 Forbidden.

Each request carries the key in the `x-api-key` header, alongside the version header:

```bash
curl --fail-with-body -sS \
  "https://api.anthropic.com/v1/compliance/organizations" \
  -H "x-api-key: $ANTHROPIC_COMPLIANCE_ACCESS_KEY" \
  -H "anthropic-version: 2026-10-21"
```

This call needs the `read:compliance_org_data` scope. Endpoints for users, user preferences, and group members need `read:compliance_user_data` instead.